An Owner comparing **Certificates** on a Claude Enterprise MCP tunnel needs one certificate authority (CA) fingerprint from every install, whether it is running or stopped. Two installs on the same cluster or host are each printed separately. What identifies an install depends on how it was deployed: its deployment directory on Docker Compose, or its name together with its cluster context on Helm. The engineer gathers these fingerprints in the tunnel check step called "List the CAs in use."